An engineer writing a log-analysis command-line tool in Rust hears from a Python colleague that Anthropic's SDK repository has sample code for handling requests that Claude declines. He searches the Rust repository for the same sample and finds nothing, so he wonders whether his checkout is incomplete.

His checkout is fine. The Anthropic Rust SDK repository, `https://github.com/anthropics/anthropic-sdk-rust`, does ship runnable programs under `examples/`, but the refusal-fallback / `fallbacks` examples are not among them. Those examples, which show client-side middleware registration, fallback state and the server-side `fallbacks` parameter, appear in the other SDK repositories: Python, TypeScript, Java, Go, Ruby, C# and PHP.

He can still use the Rust `examples/` programs for exact Rust syntax on the topics that they cover, and the repository's `api.md` lists method signatures.